**Q: Is there any way to stop retyping my password every time Claude does a browser task on the same site?**

Yes. Anthropic's Claude changelog entry of Dec 18, 2026 announced saved logins for Claude's browser tasks, a beta feature for individual accounts. You save a login one time, and on later visits Claude's cloud browser can sign in to that site for you. The announcement illustrated it with a chat request to reorder from a site, followed by a card asking to let Claude sign in with a saved login. At the time of the announcement, the beta was rolling out gradually on Pro, Max, and Ultra plans in the US, and some logins can't be saved.